Before a `stage_*` tool is wired into a merchant agent built on anthropics/commerce-agents, the user is asked to restate the approval entries. For everything else, `/add-commerce-flow` has Claude confirm just the items that the new flow alters. The approval surface and the `require_host_approval` value are recorded for merchant agents, next to the role, renderer modes, stubbed backend methods and v1 index. All of them live in the project's `CLAUDE.md`, under this heading:

```
## Commerce agent decision record
```